The Claude mobile app, on both iOS and Android, has a new-session page that can be opened from a link. This is a separate path from Claude Code's `claude-cli://` deep links, which are URLs that launch Claude Code in a new terminal window through a handler registered on macOS, Linux, or Windows. A link meant for a phone targets the Claude app's new-session page instead.